A developer building a newsroom dashboard chains a formatting step onto every asynchronous Claude call and keeps only the final future. To stop a call when an editor navigates away, she has been storing the original future in a side map as well.

With the Anthropic Java SDK at version 3.19.0 (2026-12-09) or later, that map is unnecessary. The release made the in-flight HTTP request abort when a future derived from an async method's `CompletableFuture` is canceled, the same as when the original is canceled.

```java
var formatted = future.thenApply(Object::toString);
formatted.cancel(true); // aborts the request
```

Closing an `AsyncStreamResponse` (an asynchronous stream) or an `AutoPagerAsync` (an asynchronous pager) that is still waiting for its response aborts the request too. All of this needs Java 9 or later, and `orTimeout` and `completeExceptionally` still leave the request running.